A `404` on an Access Transparency log tile URL ending in `.p/{width}` may simply mean that the tile has filled since you learned its width. The full tile can be there while the Compliance API (where the log is in beta) no longer answers for the earlier form. Your client should then request the full tile itself. Standard clients already include this step, which C2SP tlog-tiles assigns to the client: the partial-to-full tile fallback.